Claude Sonnet 5.5 has `high` as its default effort level. On September 24, 2026, Anthropic ran it four times on its SWE-bench Pro coding subset: two runs at `high` and two at `medium`. A cap of 16,384 tokens per turn applied, and none of the model's attempts were cut off by it. The results are counted over 478 problems, and the Claude Sonnet 5 figures placed beside them are counted over those same problems from their August 2026 runs.